"S2S OAuth with Redis Caching (Production Pattern)" is an example in the oauth skill of the Zoom plugin, a partner-built Claude plugin kept in Anthropic's knowledge-work-plugins repository on GitHub. Its file is `partner-built/zoom-plugin/skills/oauth/examples/s2s-oauth-redis.md`. S2S stands for Server-to-Server. The example describes itself as a "Production-ready Server-to-Server OAuth implementation with Redis token caching and auto-refresh middleware," and it is written as a Node.js Express application.